Whenever an outage starts, Raj's company opens a new Slack channel with a name like `inc-payments`. As an Owner, he wants Claude to have the debugging tools in all of those channels, without setting each one by hand and without changing the sales channels.

In Claude Tag, tools like these come from an environment, and where he chooses it decides its reach. Chosen on a channel, it changes only that channel's sessions. Chosen on a workspace, it covers every channel in the workspace that has no choice of its own. Chosen on the **Slack** page, it covers every workspace. None of those fits, so Raj uses a channel rule matching `inc-*`, which goes ahead of the setting on the workspace or **Slack** page it's for. Rules are skipped in Slack Connect channels and don't replace a self-hosted environment that's limited to some members or deleted.